Hundreds of students share one AI tutor at an online language school, and its developer has a worry. If one student feeds the tutor manipulative instructions, could they affect the next student's lesson? Could a hijacked chat reach into earlier ones?

Anthropic's Zero Trust for AI Agents guide answers with memory isolation, which enforces strict boundaries between sessions and between users. According to the guide, both of the developer's fears come true when those boundaries are missing: poisoned context from one conversation can influence future interactions, and a compromised session can access data from previous ones.

The control is to separate memory by user and by session. The guide says session isolation ensures that information from one conversation cannot affect another, which limits how long any successful poisoning attempt persists.